The video-game-studio skill, part of the Video Game Studio plugin in the Claude marketplace, names seven kinds of game in its description: platformer, racing, shooting, puzzle, quiz, card and arcade. The description also says the skill is for games that someone wants as a present or for a website.